**How does my backend learn about session activity on self-hosted Claude Managed Agents?** *I'm designing the integration from scratch and planned on webhooks: one to update our database, one to wake up workers.*

Change both parts of the design, because a self-hosted server sends no webhook notifications. They are a feature of the hosted service only, so a handler waiting for one from your server never runs.

To keep your database current, follow each session on the event stream, which matches the hosted service's stream and works with the same SDK. For the workers, have them poll for work. Keep one polling each environment, since a session that needs a worker and has none stalls without an error.